An online furniture retailer wants two agents kept apart. One reads product reviews written by strangers, and the other holds the key to the inventory system and changes stock records. The developer's first design uses a naming convention and two workspaces in one Google Cloud project. Both agents run on Claude Managed Agents, in beta, through Claude Models on Google Cloud (Anthropic managed).

Two workspaces in one project do not separate access on this platform. Access is controlled by Google Cloud IAM, and an IAM role covers all the workspaces within its project.

The fix is to use separate Google Cloud projects for different trust levels. The review-reading workload goes in one project. The inventory workload goes in a second project, together with its vault, which is the Managed Agents store for credentials such as the inventory key. A role granted in the first project then covers that project's workspaces.